Lena is publishing a Claude Code plugin with an automatic check that can be turned on and off. She isn't sure such a switch is worth having, and she has already had one user ask how to disable it.

The plugin-dev hook-development skill calls these temporarily active hooks: event-triggered scripts that activate conditionally by checking for a flag file or a configuration value. It names four use cases for them: enabling strict validation only when needed, temporary debugging hooks, project-specific hook behavior, and feature flags for hooks.

Its recommended practice addresses Lena's user directly. The activation mechanism should be documented in the plugin README, so that users know how to enable or disable the temporary hooks. If her hook looks for a flag file, the README should name that file; if it reads a configuration value, the README should name that setting.